"Could a bug in this loop buy us a hundred licenses?" The finance controller of a toy company asked this before approving a script that invites new employees to the company's Claude Enterprise (claude.ai) organization. The developer had started building a spending guard around the call.

The Admin API does not purchase a seat when it creates an invite. If the organization's plan draws members from a finite pool of purchased seats and none is free, `POST /v1/organizations/invites` fails with a 400 error.

The script does need to handle that 400. A runaway loop could still drain the existing pool, because each `pending` invite consumes a seat on such a plan. A seat returns to the pool when an invite is withdrawn or expires, or when a member is removed, and the script can send the failed invitation again once one is free.